Midway through the year, a clinic director decides that his experienced spring students no longer need every piece of work to wait in a formal queue. Everything else about the clinic is staying the same, and he has no wish to answer all the setup questions again.

The Legal Clinic plugin for Claude handles this with its `customize` skill, which offers guided customization of the legal clinic profile. It lets a user change one thing without re-running the whole cold-start interview, the professor's one-time setup performed by the `cold-start-interview` skill. The items it can adjust include the clinic profile, jurisdiction, supervision style and practice-area templates.

The director would use `customize` to change supervision style alone, moving from the formal review queue to one of the plugin's other two styles, configurable flags or lighter-touch.